**`content_expires_at` is counted from the message**

`content_expires_at` gives a flagged message's expiry time in a Safety Cases API (beta) read. It lands no later than 28 days after the message's own `created_at`. For example, a message created at `2026-11-23T17:58:12.482913Z` can carry `2026-12-21T17:58:12.482913Z`. The time stays put while the Safety Case is open, and the message may stop being readable even earlier. Read and save each message in the case's `transcripts` as soon as the case arrives.